If you're hunting for a switch to let Claude look things up online and can't find one, nothing is missing. In the unified Claude experience, where chat and Cowork share a conversation, Claude runs searches when they're useful, without you enabling anything first. For members of Team or Enterprise plans, the capability may be disabled, because an organization's Owner is able to shut it off. The feature is called **Web search**.